**Claude returned an empty response to my "job started" result, I left it out, and now the job is done. Should I merge both texts into one block?**

Replace the block instead. The last `user` message holds the async call's first running result, and your new result is final, so use the new one alone and keep the job ID:

```json
{
  "role": "user",
  "content": [
    {
      "type": "tool_result",
      "tool_use_id": "toolu_01",
      "content": "Job 12: 227 passed, 1 failed: test_login"
    }
  ]
}
```

The Claude API would accept a single block with both texts. However, wording that says the work is still running can lead Claude to call the `wait` tool and not report the outcome.